**What allowing a simulator changes**

Allowing a device in the iOS Simulator pane of Claude Code Desktop (public beta on macOS) removes the prompts for Claude's actions on that simulator, such as tapping, typing, and taking screenshots. Launching the app is handled differently. You approve a launch as the session's permission mode requires, so an allowed device can still produce a launch prompt even though Claude's taps on it go ahead unprompted.